Open scripts can outlive the error that stopped their agent. In Claude Managed Agents (beta) with async tools, many errors halt the agent and leave its scripts open, and an interrupt is how a developer ends them. A monitor watching the session's stream sees this as a `session.error` event followed by a session that stays `running`, which is normal behavior while any script is open.